Moving cloud infrastructure away from Terraform, CloudFormation, AWS CDK or Azure ARM and into Pulumi is one of the jobs covered by a plugin in the Claude plugin marketplace. The same plugin supplies skills for writing infrastructure as code, for troubleshooting deployments and for managing secrets. Its stated purpose is "Build cloud infrastructure with Pulumi," and it is listed under the name Pulumi.